**Q: In Python I looped over `message.content` to print tool calls. I copied that into my TypeScript agent. Is the path the same?**

It is one level deeper. In the TypeScript Claude Agent SDK, check `message.type === "assistant"` and loop over `message.message.content`. A block with `block.type === "tool_use"` is a tool call, and it carries `block.name` and `block.input`. Read the final answer from `message.result` when `message.type === "result" && message.subtype === "success"`. Here `converterServer` is an in-process server made with `createSdkMcpServer`:

```typescript
for await (const message of query({
  prompt,
  options: {
    mcpServers: { converter: converterServer },
    allowedTools: ["mcp__converter__convert_units"]
  }
})) {
  if (message.type === "assistant") {
    for (const block of message.message.content) {
      if (block.type === "tool_use") {
        console.log(`[tool call] ${block.name}`, block.input);
      }
    }
  } else if (message.type === "result" && message.subtype === "success") {
    console.log(message.result);
  }
}
```

These `type` string checks take the place of Python's `isinstance` checks.